Auto-generated titles in a landscape-architecture firm's Cowork browser all read "[system prompt content not shown]". The developer took the first `user` message of each transcript as the title.

That record is not something a person typed. In the example response of the Compliance API local session messages endpoint (Claude Enterprise only), the first record is a stand-in for the hidden system prompt:

```json
{
  "role": "user",
  "model": null,
  "provenance": { "type": "synthetic_marker" },
  "content": [
    { "type": "text", "text": "[system prompt content not shown]", "truncated": true }
  ]
}
```

The ordinary user and assistant messages in that same example carry `provenance: null`, and the assistant messages name the model that served them, such as `claude-opus-5-6`. Since `role` alone cannot separate the marker from a real prompt, skip records whose `provenance` type is `synthetic_marker` when picking a title.